To drop straight into a Word document, a chart image needs a width of 6 to 10 inches, which is given as the standard Word embedding size. It also needs print-quality resolution of 300 DPI, a white background, and the lossless PNG format. All chart files produced in Task 4 (Chart Generation) of the initiating-coverage equity research skill in `anthropics/financial-services` have to satisfy these conditions.